A cardiac electrophysiologist testing an ablation catheter assumes the protocol's dosing part is only for pills and plans to skip it. Section 6.1.2, Dosing and Administration, of the FDA Clinical Protocol Template in Anthropic's anthropics/healthcare clinical-trial-protocol skill acknowledges that much of its guidance is specific to drugs, but says similar considerations apply to certain devices. It gives two examples: some devices have adjustable settings, including settings for energy delivery to participants, and other devices must be sized correctly for individual participants. Such considerations should be described for devices, as applicable, in the same way that drug dosage is. Since his catheter delivers adjustable energy, he uses 6.1.2 to explain how settings are chosen for each participant, and how a size is selected if one must be matched.